**Since adaptive thinking is compatible with forced tool calls, I'll get Claude's thinking back with the call, correct?**

That doesn't follow. Compatible means the request works: on a model that accepts forced tool use, such as Claude Opus 5, you can combine adaptive thinking with `tool_choice` type `tool` (a tool you name) or `any` (a tool Claude picks). Claude still skips thinking when the call is forced, so the response holds no `thinking` block and opens with the `tool_use` block.

Code that logs or displays thinking should handle its absence on forced requests. When you want Claude to be able to think before calling a tool, leave `tool_choice` at `auto`. Manual extended thinking, `thinking: {type: "enabled"}`, isn't a workaround, because it returns an error with forced tool use.